Does your identity issuer format the token subject the same way every time? If so, a Claude API federation rule can match on the subject, using a value that covers your organization or project plus the branch or environment. The Workload Identity Federation match field for this is `subject_prefix`. Check the end of the value before you apply: unless the last character is `*`, the rule requires the whole subject to be equal to what you wrote.